**I want a command to fire before Claude uses Bash in my CI job. What does the hook definition look like in the Claude Code Base Action?**

Define it under the `hooks` key of the JSON you give the `settings` input of `anthropics/claude-code-base-action`. The README's inline example uses `PreToolUse`, an array whose entry has two parts: a `matcher`, here `"Bash"`, and a nested array that is also called `hooks`. Each object in the inner array has `"type": "command"` and a `command` string:

```json
{
  "hooks": {
    "PreToolUse": [{
      "matcher": "Bash",
      "hooks": [{
        "type": "command",
        "command": "echo Running bash command..."
      }]
    }]
  }
}
```

Watch the two levels: the outer `hooks` is an object holding `PreToolUse`, while the inner `hooks` is the list of commands attached to that matcher.